**I got a pager back from `ListAutoPaging` in the Anthropic Go SDK and I'm unsure how to consume it. Where do errors show up?**

They show up after the loop, through `Err()`. For Admin API lists such as organization members, the Go pattern has three parts. `for users.Next()` advances to the next item, crossing page boundaries automatically. `users.Current()` returns the item you're on. When the loop ends, `users.Err()` tells you whether something failed.

```go
users := client.Beta.Organization.Users.ListAutoPaging(ctx, anthropic.BetaOrganizationUserListParams{Limit: anthropic.Int(10)})
for users.Next() {
	user := users.Current() // ...
}
if err := users.Err(); err != nil { /* handle */ }
```

Put your failure handling inside that final `if` block, and run the check before treating the members you collected as the complete list.